Tomás, a DevOps engineer at a game studio, remembers an access rule for an old build pipeline that a colleague archived last spring. He wants to see how it was configured, but when he lists the organization's rules it isn't there, and he wonders whether it is gone.

The rule is hidden by a default. In the Claude API, List Federation Rules (`GET /v1/organizations/federation_rules`) excludes archived rules unless the caller asks for them. The optional boolean query parameter `include_archived` defaults to false, and setting it to true brings archived rules into the results:

```bash
curl "https://api.anthropic.com/v1/organizations/federation_rules?include_archived=true" \
    -H 'anthropic-version: 2026-10-21' \
    -H "Authorization: Bearer $ANTHROPIC_API_KEY"
```

The variable in the `Authorization` header must hold an OAuth access token with the `org:admin` scope; an Admin API key is not accepted here.